The name and town of a business in the heading and page title, separate sections for services, prices and opening hours, and photos of comparable businesses: these are the elements WeInc lists for a newly made site. The look comes from colours and fonts chosen to suit the type of business, and a user who wants a particular colour can request it instead. The plugin that produces such sites through Claude is Instant Website by WeInc.